Several new publishers joined a plugin marketplace this month, and Tomás has been asked to bring the stored list of owner accounts up to date from his laptop.

For the `owner-liveness-sweep` action in anthropics/claude-plugins-community, he runs the sweep script from the repo root in `refresh` mode, pointing it at the marketplace file and the baseline file:

```bash
MARKETPLACE_PATH=.claude-plugin/marketplace.json \
BASELINE_PATH=.github/owner-baseline.json \
MODE=refresh \
bash .github/actions/owner-liveness-sweep/scripts/sweep.sh
```

This adds live owners missing from the baseline and prunes owners whose entries have left, without rewriting any recorded account id. The mode refuses to run while an `identity_changed` finding is present. Once the script has updated `.github/owner-baseline.json`, Tomás opens a PR with the updated baseline.